Of 60,727 candidate vulnerabilities that Claude models had found in open-source software by December 5, 2026, Anthropic had passed 5,279 to the projects' maintainers, and 1,424 had received patches. Each stage after discovery holds a far smaller number than the one before it. Anthropic Cybersecurity Lead Michael Moore published these figures on December 18, 2026, and wrote that the speed of verification, disclosure, and patching was what limited progress in Project Glasswing.